**Default scopes in Claude Desktop gateway single sign-on**

The default scopes for Claude Desktop single sign-on to an LLM gateway are `openid profile email offline_access`. With them, the ID token that reaches the gateway carries the standard OIDC claims `sub`, `email`, and `name`. It also carries whatever the identity provider includes for the `profile` scope, so the complete list depends on the provider. You can confirm it by taking the `Authorization: Bearer` value that the gateway receives and base64-decoding its middle segment.